**Are any of the organization-level MCP Tunnels endpoints in the Claude API still current, or is the whole set deprecated?**

The whole set is deprecated. The MCP Tunnels endpoints under `/v1/organizations/tunnels` are documented in the beta organization part of the Claude API reference, and each of the nine carries the Deprecated label. Five of them deal with tunnels and their tokens: List Tunnels, Get Tunnel, Archive Tunnel, Reveal Tunnel Token and Rotate Tunnel Token. The other four deal with tunnel certificates: Create Tunnel Certificate, List Tunnel Certificates, Get Tunnel Certificate and Archive Tunnel Certificate. The marking covers the GET requests as well as the POST requests, so no endpoint in this group is exempt.